# Code review: a Dockerfile whose Claude Code install hangs

**Change under review.** The author added Claude Code to a build image and reported that the build hangs at this step on a laptop running Docker Desktop. No working directory is set before it.

```dockerfile
RUN curl -fsSL https://claude.ai/install.sh | bash
```

**Comment 1: set a working directory first.** One fix for a Claude Code install that hangs in Docker is to give the build a working directory before the installer runs. Place a `WORKDIR` instruction above the `RUN` line:

```dockerfile
WORKDIR /tmp
RUN curl -fsSL https://claude.ai/install.sh | bash
```

The install command stays as written. The order is what counts, because the directory has to be set before the installer starts.

**Comment 2: check Docker Desktop's memory.** The second fix isn't in the Dockerfile. Docker Desktop runs a virtual machine, and build containers share the memory allocated to that machine. Open **Settings > Resources** in Docker Desktop, raise the memory limit, and rerun the build. This step applies when the build runs on Docker Desktop.

**Author's question.** How much memory does the installer need?

**Reply.** The install script states a figure in the message it prints after an out-of-memory kill on Linux:

```text
Installation was killed before it could finish (exit code 137). This usually means the system ran out of memory.
Claude Code needs roughly 512MB of free memory to install. Free up memory, then run this script again.
```

That number is free memory at install time, roughly 512MB.

**Verdict.** Changes requested: add `WORKDIR /tmp`, and raise the Docker Desktop memory limit if the build still hangs.